**Q: How do I start a doc in Claude? Is there a command?**

Claude Docs gives you several starting points. In any conversation, you can simply ask for a doc, begin your request with `/docs`, or select "Output" and then "Docs" from the message box. Claude asks a few questions and then drafts on screen.

You can also begin from a template:

1. Go to the Artifacts tab. If you see your library instead, open it and select "Artifacts" if you see tabs. If no templates are on the page, click "New" in the top right.
2. Select a Docs template from the gallery.
3. Describe the doc you want.